**Q: Token endpoint URL rules for a Claude Tag authorization server? Mine has `:8443` and a query string.**

A: Both of those have to go. The Claude Tag console accepts a token endpoint address for an authorization server only when it meets these format rules:

- It is at most 256 characters long.
- It may have a path, provided the path has no spaces or special characters.
- It has no port number. The console drops `:443` if you include it, but `:8443` isn't accepted.
- It has no query, fragment, or sign-in details.

An address such as `https://auth.example.com/oauth2/token` fits: it has a plain path and none of the disallowed parts. It must also be an HTTPS address with a domain name that is reachable from the internet.